An event planner asks Claude which tasks remain for a conference, reads the text list, then jumps to another browser tab to tick items off. She makes that trip twenty times a day.

Interactive connectors remove the trip. A connector links Claude to an outside tool, and some connectors can display interactive interfaces directly within a Claude conversation. Instead of only returning text, they open live apps such as dashboards, task boards or design tools right in the chat. If her task tool's connector is one of these, she can check off tasks, filter data or adjust settings without leaving the conversation. Only some connectors offer this. Any action she takes inside the interface uses the same permissions she granted when she connected the tool.